Transparency log endpoints in Anthropic's Compliance API (beta) all answer `404` until an organization's log exists. Enabling Access Transparency, which is available to eligible customers, does not create the log immediately. Anthropic creates it when the first Access Transparency event after enablement is recorded for the organization. From then on, each such event (`anthropic_access` or `cmek_preserve`) recorded for the organization is appended to this signed, append-only record.